# Help desk FAQ: which browser does Claude open?

These answers apply to Claude Team and Enterprise organizations that have turned on both the built-in browser, which runs in the side panel of Claude Desktop, and the Claude in Chrome extension.

**Who decides which browser opens first?**
Each user does. People who already use Claude in Chrome keep it as their default, and everyone else begins with the built-in browser.

**Where do I change my default?**
Go to **Settings > Capabilities** and find **Where Claude works**. If that section isn't there, open **Settings > General** and find **Tasks**. Under **Preferred browser**, pick **Built-in browser** or **Chrome (Claude in Chrome)**.

**My message box shows Chat and Cowork. Is the path different?**
Yes. In that legacy layout, **Preferred browser** is in **Settings > Cowork**.

**What happens when my preferred browser isn't available?**
Claude carries on with the other browser. The exception is a request that names a browser, such as asking Claude to do the task in Chrome. Claude then asks you before it switches.

**Do I have to start a browser task in the desktop app?**
No. You can also start browser tasks from the web or from your phone. The built-in browser is available on web and mobile when the desktop app is online, and it needs the desktop app to be open.